A developer at a travel booking company selected the observe-only option for a prompt-screening server and then saw no traffic from Claude at all. One switch was still off.

Shadow mode in Inference hooks, the Claude Enterprise feature that asks your AI security server for verdicts, needs two settings. An Owner or Primary owner changes them on the Inference hooks settings page:

1. Under **Failure handling**, set **Mode** to **Shadow mode**.
2. Turn on **Enforce verdicts**, so that prompts flow to the server.

With **Enforce verdicts** off, the server is never contacted, which explains the silence. Once shadow mode is active, the page displays a **Shadow mode — not blocking** badge, and denies block nothing.

When the company is ready, it exits by setting **Mode** back to **Allow the request** or **Block the request**. Verdicts are then enforced again once enforcement is on.